A real estate brokerage keeps a database table that maps each regional office to the IDs of its Slack workspace and channel. The developer who maintains it wrote a cleanup rule: whenever a lookup through the Claude Tag API returns `404`, drop the row. One night the rule emptied the whole table.

In the Claude Tag API, a beta for Claude Enterprise organizations only, a `404` on a stored channel or workspace ID means the resource was removed or got another ID. The fix is to look up the current ID: find the workspace in the list of workspaces, or find the channel by Slack's own IDs.

The rule also needs a guard. If listing workspaces fails too, for example because the `anthropic-beta: experimental-claude-tag-2026-10-21` header is missing, the stored ID might still be valid. The job should keep it and fix that error first.